**Q: How can I confirm that Claude Code is withholding one of my env vars from a remote MCP server, and see which one?**

Check the debug log. Claude Code reads credential variables such as `ANTHROPIC_API_KEY` as empty in a remote server's `url` and `headers`, and when one of those fields references such a variable that you have set, it writes a log line naming the variable. Start Claude Code with a debug file:

```bash
claude --debug-file /tmp/claude-debug.log
```

Then search `/tmp/claude-debug.log` for the phrase `never expanded toward a remote server`. The line is tied to covered variables that you have set, although a covered name reads as empty in either case.